**Pausing the coordinator took down the whole festival plan**

A music festival's scheduling tool has a coordinating agent plus helpers for stage times, artist travel and catering, all in one multiagent session on Claude Managed Agents. The developer added a button meant to halt just the coordinator and left out any target, assuming the main agent was the default:

```ts
await client.beta.sessions.events.send(sessionId, {
  events: [{ type: 'user.interrupt' }],
});
```

This TypeScript call names no `session_thread_id`, and in a multiagent session that means every non-archived thread is interrupted. The primary thread is among them, but the effect is not limited to it, which is why travel and catering halted too.

The untargeted form suits a button that stops everything. Stopping one thread requires passing `session_thread_id`. One exception applies: with all threads paused at the session's budget cap, the interrupt is accepted and ignored.